Yusuke Kaji, General Manager of AI for Business at Rakuten, told Anthropic in a Q&A about Claude Managed Agents that Rakuten had a strong hunch early on about what agents would require. To move beyond chat-based AI interaction, they would need persistent compute, memory and storage. Rakuten's engineers invested significant effort in building that infrastructure from scratch, and Kaji called this "the right call at the time, because no one else had done it before."